"We're on AWS, so we're exempt," a developer at a furniture wholesaler tells her colleagues. Their agent reads supplier portals on screen and clicks through to reorder stock. Then the first request to Claude Fable 5.2 comes back with a 400 error.

The agent declares `computer_20251124`, the earlier computer use tool, and the exemption she remembered is narrower than AWS as a whole. It covers Amazon Bedrock only, where Claude Fable 5.2 is reached on the `bedrock-runtime` endpoint with an inference profile ID such as `global.anthropic.claude-fable-5-2`. There, Claude Fable 5.2 doesn't reject the tool.

Her team calls `claude-fable-5-2` through Claude Platform on AWS, which is a separate platform. On it, and on every other platform besides Bedrock, a Claude Fable 5.2 request declaring `computer_20251124` fails with a 400 error. Her fix is to declare `computer_toolset_20260801` instead.